An independent cinema is closing for five weeks of reseating, and its daily agent that writes showtime blurbs has nothing to write about. The developer wants it quiet until reopening, and worries that dozens of stale jobs will fire at once afterward.

Claude Managed Agents (beta) has a reversible pair of calls for a scheduled deployment, which is an agent run on a recurring cron schedule:

```
POST /v1/deployments/{deployment_id}/pause
POST /v1/deployments/{deployment_id}/unpause
```

PauseDeployment suppresses the scheduled triggers. UnpauseDeployment resumes from the next occurrence and doesn't backfill, so the five weeks of suppressed triggers are never replayed. If blurbs are needed before that next occurrence, `POST /v1/deployments/{deployment_id}/run` triggers a run immediately, and it works during the pause too. Raw HTTP requests need the `anthropic-beta: managed-agents-2026-04-01` header.